HTTP `503` on `POST /v1/user_profiles/{id}/unlink` means that the Claude API might have ended only some of a Linked billing customer's connections (Claude Platform OAuth, beta). Two recoveries exist:

- **Revoke each `connection_id`** that you had stored before the failed request, through `auth.claude.com`. This works at any time and doesn't touch connections that the customer made since.
- **Repeat the unlink with backoff.** This works within a day of the first request, and it also ends any newer connection.